**Q: My understanding is that remote development with the Base44 plugin only works from Claude Code. Is that a real limit?**

It isn't. The `base44-remote-dev` skill in the Base44 plugin, listed in the Claude plugin marketplace, is for developing a Base44 app remotely from your own coding agent, and the listing names three options for that agent: Claude Code, claude.ai, or any MCP client. Claude Code is one choice among them. The remote development works by connecting the agent to the Base44 sandbox, Base44's cloud environment for developing an app. According to the listing, cloud agents make that connection over MCP, the protocol that MCP clients use.